`perf_fields` is an entry in `_state.json`, the state file used when hill-climbing a Claude-powered app against an eval. If the goal of the climb is cost, `cost_usd` must be in `perf_fields`. If the goal is latency, `latency_s` must be there. The requirement holds whether or not the field was picked as a display column when the eval was built, because the goal forces the column.